# How to move a credential out of the query string in a Claude for M365 manifest

This procedure is for admins who deploy Claude for Excel, PowerPoint, Word, or Outlook through an LLM gateway, Amazon Bedrock, Google Cloud Vertex AI, or Microsoft Foundry and who pass settings in the manifest's URL.

**1. Check whether the URL needs a credential at all.** The preferred setups are a bootstrap endpoint, set with `bootstrap_url`, or Entra ID sign-in, set with `gateway_auth_source=entra`. Either one keeps credentials out of the manifest and out of every URL. Continue only if you are keeping URL configuration.

**2. Find the sensitive keys.** Six keys belong after `#` and never after `?`: `gateway_token`, `azure_api_key`, `google_client_secret`, `otlp_headers`, `inference_headers`, and `mcp_servers`. On every load the browser sends the query string to the server, and request logs record it. The fragment, which is the part after `#`, stays in the browser.

**3. Rewrite the URL.**

```text
before: https://pivot.claude.ai/?gateway_url=https://ai-gateway.example.com/v1&amp;gateway_token=sk-gw-xxxxx&amp;m=excel3p-1.0.0.1
after:  https://pivot.claude.ai/?gateway_url=https://ai-gateway.example.com/v1&amp;m=excel3p-1.0.0.1#gateway_token=sk-gw-xxxxx
```

Make this edit in two places: `SourceLocation` and the `Taskpane.Url` resource. Because the manifest is XML, leave each `&` written as `&amp;`.

**4. Raise the version.** Increase the number in the `<Version>` element, for example from `1.0.0.1` to `1.0.0.2`. Microsoft requires a higher number for every manifest change, and Office can go on using the old manifest if the number stays the same.

**5. Redeploy** the manifest from the Microsoft 365 admin center.

The add-in writes a console warning when one of the six keys arrives in the query string. From October 19, 2026, it ignores the key in that position.